**One message in a Claude remote session transcript has `content_unavailable: true`. What is that flag, and what do normal messages contain?**

The Compliance API sets `content_unavailable` to `true` when it can't return that message's content at all, for example because the content exceeds size bounds. An ordinary message has it set to `false`:

```json
{
  "id": "csev_01BcDeFgHjKmNpQrStUvWxY4",
  "role": "assistant",
  "created_at": "2026-07-01T17:04:06Z",
  "content": [
    {
      "type": "text",
      "text": "I'll start by reading the spreadsheet...",
      "truncated": false
    }
  ],
  "sent_by_user_id": null,
  "content_unavailable": false
}
```

Every message from the remote session messages endpoint has an `id`, a `created_at`, a `role` of either `user` or `assistant`, and a `content` array. That array holds three block types: `text`, `tool_use` for tool calls, and `tool_result` for their results. The endpoint serves Claude Enterprise organizations only.